Forty teachers at a rural public district have each asked the technology director whether they may use Claude, and he would rather not have forty people agreeing to legal terms separately. Claude for Teachers, Anthropic's free offering for verified US K-12 educators, gives him two routes.

On the individual route, each educator verifies with a school email and personally accepts the K-12 terms. On the organizational route, an authorized administrator of the school or district sets up a free Claude Enterprise organization. Teachers then join through district single sign-on, and the district agrees to the K-12 terms a single time on everyone's behalf. That acceptance covers the data processing agreement (DPA) and, because his district is public, the US K-12 Public Sector Addendum too.

The organizational route matches his goal, since one acceptance replaces forty.